A to-do list with a newsletter, lead follow-ups and referral requests serves one purpose: finding new clients. Other tasks could reach the same end by a different route, but people tend to pick the ones they have the time and skills to finish. Because AI's strengths differ from a person's, different kinds of work become possible to request. With Claude Duet, the advice is to identify the goal beneath the list, hand that over, and let the proactive agent work out how best to achieve it with its own strengths.